**`ToolError` and `ToolsetUsageError` in the computer toolset**

`ToolError`, from `@anthropic-ai/sdk/helpers/beta/toolsets` in the Anthropic TypeScript SDK, does not end a run. When a computer toolset tool throws it, or throws any other exception, the model reads the text unredacted and the run continues. Keep error text to fixed phrases, because an exception's message can carry screen content, a host name or a session token. `ToolsetUsageError` behaves differently: it marks a mistake in your code or options, propagates, and stops the run.